GKE clusters serve DNS in different ways, and an install of self-hosted Claude Managed Agents sandboxes has to be told which applies. Autopilot clusters use Cloud DNS for GKE, matching the value `cloudDns`. For a Standard cluster on kube-dns, run `gcloud container clusters describe CLUSTER --format 'value(addonsConfig.dnsCacheConfig.enabled)'`; an output of `True` means NodeLocal DNSCache is running and the value is `nodeLocalCache`, accompanied by `gke.kubeDnsUpstreamIP`. Left unchanged, the value is `kubeDns`. It goes in the `gke.dns` setting of the `cma-sandboxes` Helm chart.